**Claude Motion: what it makes**

Claude Motion, announced in beta by Anthropic on October 8, 2026, builds an animation from a prompt, and the result plays like a short video. Anthropic's examples include turning a quarterly report into a 30-second explainer for an all-hands, adding motion to a chart in a board deck, and making a product walkthrough for customer onboarding. The user can adjust the animation in the editor or ask Claude to change it, then download it as an MP4 file. Typing "/motion" in the Claude message box brings up the Motion option.